Marisa runs three bakeries and keeps her sales figures in Zoho Analytics. She wants to know whether weekend pastry sales have been rising since spring, and she would like to ask that in ordinary words and see the trend drawn out.

The Claude marketplace lists a plugin for this kind of need, called Zoho Analytics. Its listing summarizes the purpose as "Turn natural language into data insights." According to that listing, the plugin lets users do three things using Zoho Analytics: analyze BI (business intelligence) data, visualize trends, and answer complex business questions. Marisa's question about pastry sales falls under the second and third of these.

To get it, she opens the plugin's page at claude.com/marketplace/plugins/zoho-analytics and selects "Add to Claude," a link that opens in a new tab.